Generating `report.html` for a claude-api skill eval works even when the full report builder is missing, thanks to a file-existence test in the build commands:

```bash
R="<base directory>/shared/evals/report"
B="$R/build-report.mjs"; [ -f "$B" ] || B="$R/build-report-lite.mjs"
node "$B" .claude/hillclimb/<flow>/
```

The last line passes the flow directory, which holds the eval's results, to a Node script. Replace `<base directory>` with the base directory shown as the skill loaded. Which script runs is decided on the second line: `build-report.mjs` when it is present, and otherwise the fallback, `build-report-lite.mjs`.